`YUVRawDataI420` is the object type in which the Zoom Video SDK for Windows delivers raw screen-share frames. A pointer to it is the argument of the `onRawDataFrameReceived` callback, and its `GetStreamWidth()` and `GetStreamHeight()` methods give the dimensions. The raw-data example in the Zoom plugin (anthropics/knowledge-work-plugins) checks the pointer first and returns at once when it is null.

```cpp
void onRawDataFrameReceived(YUVRawDataI420* data) override {
    if (!data) return;

    int width = data->GetStreamWidth();
    int height = data->GetStreamHeight();
}
```